**Q: I set `disableRemotePreviewScripts` and restarted Claude Desktop. How can I tell whether HTML previews in the Browser pane have really stopped running scripts?**

Test it on that computer. In the Code tab of Claude Desktop, open any HTML file from an SSH or WSL session in the Browser pane and read the notice above the preview. If it doesn't mention scripts at all, scripts still run there.

Check three things in that case:

- Desktop's version, since `disableRemotePreviewScripts` needs v5.1231.0 or later for the Browser pane.
- Where you put the key. It belongs in server-managed settings, or in a Claude Code MDM policy or managed settings file on the computer running Desktop, not on the remote machine or WSL distribution.
- The value, which must be the JSON Boolean `true`.